Finding that one instruction in a Claude prompt is ignored says little about its neighbors. A measured example shows the spread: the forced-reasoning ritual in the scaffold left no trace in any run, yet the plan-file instruction was acted on in 17 runs out of 20. A developer trimming the prompt for cost should expect this kind of split. It comes to light through an engagement census, the per-instruction count of demanded artifacts in existing transcripts.